A leftover scheduled task is the thing to check after deleting a widget's artifact outside the widget's own page. Using "Delete widget" on that page usually takes the task with it, while any other route calls for a second step from you. For home screen widgets that Claude makes on Android (beta; Pro, Max, and Ultra), that step is opening Scheduled and deleting the task there.